A wedding photographer approved a purchase of memory cards through Claude Duet, and the shop's checkout then failed. Her card now shows a pending amount for an order that never went through, and she wonders whether she has been charged.

This is an expected possibility with Link, the Stripe digital wallet that Claude Duet pays with. When she approves a purchase, Link may place a temporary authorization on her selected payment method. The final charge is completed only if the merchant completes the purchase. A failed purchase may therefore appear temporarily as pending on the funding method she selected.

If the authorization remains pending after the failed purchase, she should contact Link Support at https://support.link.com/topics/link-agent-wallet. Link payments are available only in Claude Duet, a research preview for Pro and Max plans in the US, with a US payment method.